Asana, Glean, monday, and Zoom were named among the new productivity listings in Claude Marketplace in Anthropic's Claude changelog entry dated November 4, 2026. Claude Marketplace is the place where teams find partner tools and services for Claude. Productivity was one of four areas expanded in that update, together with security, developer infrastructure, and creative work.